Mei Lin runs a small research desk of four analysts. Her team already works with Claude, and she wants to know whether there is a ready-made set of tools for studying listed companies, so that each analyst does not have to build a routine from nothing.

The Claude plugin marketplace has a listing that matches this need. The plugin is called Equity Research, and its page is at claude.com/marketplace/plugins/equity-research. The listing describes it as "Equity research tools: earnings analysis, initiating coverage reports, and research workflows". Those three areas line up with a desk that studies companies' results and writes reports on them.

To get it, Mei Lin opens the Equity Research page in the marketplace and selects "Add to Claude", a link that opens in a new tab.